**Debugging question. One of our services was supposed to be under Enterprise Frontier Safeguards, and I'm not sure it is. What should I look at first?**

Start with the credentials the service sends. On Claude Platform, a request's workspace is determined by the Developer API key or the workspace ID that accompanies it. Enterprise Frontier Safeguards (EFS), a beta Zero Data Retention offering, is applied per workspace, so those same values settle whether EFS covers the request.

If the key or ID points to a workspace where EFS has taken effect, the service's Messages API requests are covered, whichever model they name. If it points to a different workspace that isn't on EFS, they aren't. The model in the request doesn't decide this; the workspace does.